**Worked example: locating Lesson 5 in the Claude Academy course "AI Capabilities and Limitations"**

Suppose a learner on Claude Academy sees the label "Lesson 5 of 13" above the title "Try It Out: Next Token Prediction" and wants to know how far into "AI Capabilities and Limitations" that is and what surrounds it. Counting through the course outline answers both questions.

1. The "Getting started" section comes first and supplies three lessons: "Intro to AI Capabilities and Limitations" is the first, "What We Mean by AI" is the second, and "How AI Gets Its Character" is the third.
2. Next Token Prediction is the first of the course's four core topics. Its section opens with a lesson of the same name, "Next Token Prediction", which lands in fourth position.
3. Every core topic section pairs its topic lesson with a "Try It Out" lesson, so the fifth position belongs to "Try It Out: Next Token Prediction". This matches the label, and Claude Academy lists the lesson at 5 minutes.

The lesson's navigation links confirm the count. The previous lesson is "Next Token Prediction", and the next lesson is "Knowledge", which begins the second core topic.

After Lesson 5, eight lessons remain out of 13. Six of them belong to the other three core topics, which are Knowledge, Working Memory and Steerability, each with its own topic lesson and "Try It Out" lesson.